# Worked example: closing out a shared Claude project

Priya uses Claude on a Team plan. She created a project called "Spring catalog" and shared it with three colleagues, which Team and Enterprise plans allow unless an admin has turned off project sharing. The catalog has shipped, and one colleague, Tomás, has moved to other work and no longer needs the project.

**Archive or delete?** Priya expects to consult the project when next year's catalog begins. Archiving fits, since it is meant to declutter the project list and suits completed work that may be referenced later.

**Handling access.** Her first thought is that archiving will also clear the member list. It won't. Archiving a Claude project leaves sharing permissions and members untouched: every member, each permission level, and the project knowledge are preserved, and unarchiving restores them exactly as they were. To end Tomás's access, she removes him in the project's sharing settings. As the project creator, she clicks his current role and selects "Remove access."

**Archiving.** She navigates to "Spring catalog," clicks the three dots ("..." button) in the upper right corner, and confirms that she wants to archive the project.

**A second project.** Priya also has "Catalog test," an active project that she no longer wants. From inside it, she clicks the three dots next to the star, selects "Delete," and confirms with "Yes, delete" in the pop-up. Had "Catalog test" been archived, she would have needed to unarchive it before deleting it.